**Reading the leading byte `0x02` or `0xff` of a transparency log key**

A leading `0xff`, followed by the text `axt.anthropic.com/ml-dsa-65`, marks an `ml_dsa_65` key in the beta Access Transparency transparency log of the Compliance API. A leading `0x02` marks an `ecdsa_p256_sha256` key, whose string works with tlog-tiles tools that handle ECDSA note keys, the Go `github.com/transparency-dev/formats` module among them. In both cases the DER-encoded public key comes right after the marker. These bytes are found by base64-decoding the last part of the `verifier_key` field that `GET /v1/compliance/transparency_log/keys` returns.